# Worked example: importing a project with a main chat and threads

Priya has a personal claude.ai account with a project, Garden Plan, that has a main chat and three threads. She runs Claude Desktop 20.24353.0 on third-party (3P), where her administrator has turned import on. The version matters: releases before 20.24353.0 don't import this kind of project.

She downloads her export from claude.ai and selects it with **Choose file…**. The export contains memory, so the **Review** step offers **Bring Claude’s memory too**, a checkbox available since 20.10192.0. It starts cleared because she chose a file; signing in would have left it selected. Imported memory goes into use right away in chats, tasks, and scheduled tasks, so the box is meant only for an export you made yourself. Priya made this one, and she selects it.

Garden Plan arrives as an ordinary project with four chats, one for the main chat and one per thread. Its memory comes along, apart from notes that the import can't match to a single project. Its files and scheduled tasks stay behind.

A second such project, which she shared with a friend, doesn't appear. Exports can omit projects with a main chat and threads, shared ones being an example, so she checks each project and saves what she needs from claude.ai herself.

Her first message in a thread's chat raises **Resume imported session?**, and she clicks **Trust and resume**. The lighter **Continue this conversation?** prompt, or no prompt, applies only to sessions started under the app's earlier third-party configuration on the same computer.

Had the export come from a Team or Enterprise plan, it would have lacked Garden Plan's instructions and memory.